**Planning a Claude Enterprise analytics move at your own pace**

Switching usage and cost reporting to the beta Usage and Cost Analytics API is optional for a Claude Enterprise organization. On the credentials side there is little to do: the current key works against `/analytics/usage` and `/analytics/cost`, and requests gain only `anthropic-beta: analytics-usage-cost-2026-08-24`. Until then, the four Claude Enterprise Analytics API reports under `/v1/organizations/analytics/` are still supported as legacy endpoints: `usage_report`, `cost_report`, `user_usage_report` and `user_cost_report`.